**`block.type == "text"` when rebuilding an assistant turn**

The filter `block.type == "text"` picks out the text blocks of an earlier Claude Messages API response so they can be joined into the assistant turn of a multi-turn Agent Skills conversation. Text alone is enough here, because the execution state travels with `container.id`, the code execution container's identifier, which the next request sends. With the Anthropic Python SDK and a first response named `response1`:

```python
assistant_turn = {
    "role": "assistant",
    "content": "\n".join(
        block.text for block in response1.content if block.type == "text"
    ),
}
```